**Sending, listing and streaming events in a session**

To send an event into a Claude Managed Agents (beta) session from Python or TypeScript, call `send`. To list the session's events, call `list`, and to receive them as a stream, call `stream`. All three belong to `client.beta.sessions.events`. A Go developer who capitalizes these names gets two of them right, `Sessions.Events.Send` and `Sessions.Events.List`, but `Stream` is wrong. The streaming method in Go is `Sessions.Events.StreamEvents`.